`1d` gives daily time buckets on `/v1/organizations/usage_report/messages` and suits weekly or monthly reports. The default limit at this granularity is 7 buckets, and the maximum limit is 31 buckets. Each bucket is a fixed one-day interval of aggregated usage, requested with `bucket_width=1d`. The endpoint is part of Claude Platform's Usage and Cost API, which is legacy and supported for Claude Console organizations; new integrations should rely on the beta Usage and Cost Analytics API.